Lucia inherited her consultancy's Claude Enterprise account from a colleague who left. The handover note says to switch everyone to a mid-range model, limit how hard Claude works on routine tasks, and check costs regularly, but it does not say where any of that happens.

Two places cover it. The default model and the effort caps, which limit the effort level a role can use, live in the organization settings. The default deserves attention because most members never touch the model picker, so most usage runs on whatever is set there. The regular spend review runs off the analytics dashboard, which shows adoption and spend trends: spend by model, top consumers and where usage is climbing. Lucia makes the two changes in organization settings, then opens the dashboard at each review to see how spend has responded and whether a setting needs another adjustment.